# Design note: Claude Desktop versions and Claude for Government settings

**Context.** An agency must decide whether to distribute Claude Desktop updates itself. The choice matters because some settings on the Claude for Government **Config** page name a minimum Claude Desktop version, and earlier versions ignore them.

**Option A: the agency ships updates.** **Block automatic updates** keeps Claude Desktop from downloading and installing updates on its own. It is off by default, applies to Claude Desktop on macOS and Windows, and should be on only when the organization distributes the updates. The agency then controls when devices reach the versions below.

**Option B: automatic updates stay on.** **Restart deadline for updates** limits how long a downloaded update waits before Claude Desktop restarts to install it. It accepts 1 to 72 hours and otherwise follows Claude Desktop's default.

**Settings with a version floor:**

| Setting | Minimum Claude Desktop version | Default |
| - | - | - |
| **Telemetry traces** (beta) | 1.22209.0 | Off |
| **Check for updates on releases.claude.com** | 1.26832.0 | Off |
| **Restart deadline for configuration changes** | 1.40609.0 | Claude Desktop's default |

**Telemetry traces** applies to all products and lets the events of one request be followed together. Traces hold message and tool content only for categories selected in **Telemetry content capture**. There, **Tool results** adds tool output only with traces on, while **Full requests and responses** can carry it either way.

**Check for updates on releases.claude.com** moves the update check from `api.anthropic.com` to `releases.claude.com`. Under Option B, a network that blocks `api.anthropic.com` needs it on, with `releases.claude.com` allowed for the check and `downloads.claude.ai` for new versions.

**Restart deadline for configuration changes** caps how long a member can postpone a restart after the app detects a changed configuration, from 0 to 336 hours (14 days).